**How to save attributed accounts as a Common Room segment**

This procedure comes from the roi-attribution skill in Common Room's plugin for Claude, part of Anthropic's knowledge-work-plugins repository. It starts once attribution has matched reps' actions to CRM Account records, and it ends with those companies stored in a Common Room segment, a named list of organizations. Three tools from Common Room's MCP server do the work.

1. **Find the organizations.** Attribution yields Account records, but the segment holds Common Room organizations. Look up the organization for each matched Account by its domain, calling `commonroom_list_objects` with objectType Organization.

2. **Build the name.** The name is drawn from three parts of the analysis. The definition is the set of rules agreed with the customer before any counting, covering stages, opportunity types, amount, match rule and timing. The slice is the portion of rep activity examined, such as one rep or one play. The window is the date range.

3. **Get approval.** Put the name and the count in front of the user, and check whether that name is already taken, before making the creation call.

4. **Create the segment.** Call `commonroom_create_segment` with entityType organization and no filter. Members are added explicitly in the next step.

5. **Add the members.** Use `commonroom_update_object` to put the organizations into the new segment. One call takes up to 100 organizations, so a longer list is split across several calls.

The two type values differ in capitalization: the lookup uses objectType Organization, while the creation call uses entityType organization.